Jun owns a feature that is partway through rollout. She'd welcome a concrete plan for backing it off during an incident, but she wants a person to make the actual change.

Anthropic's On-Call Kit illustrates that division of work in its fictional web-shop example. For INC-372, Claude's diagnosis ended with a ramp plan for a feature flag: step the new-checkout-flow flag from 25% to 10% to 0%, with 10-minute holds, and abort and restore if the decline rate moved. The on-call engineer executed it by hand in four minutes. In the example's words, "Claude wrote the plan; a human ran it."

This matches the loop that the kit describes: Claude investigates an alert and posts a first-pass diagnosis, and a human decides what to do. It was the fictional team's first flag-ramp proposal.